**Q: Is an in-memory `HashSet` of call IDs enough to stop my C# Managed Agents client from rerunning custom tools after a reconnect?**

No, the record has to be kept in storage that outlives the client, and it should exist before you add reconnects. Change the function that runs custom tools so it saves the call's ID before starting the tool and saves the output before sending it. When a saved call turns up as waiting, resend the saved output, or report an unknown outcome as an error:

```csharp
await client.Beta.Sessions.Events.Send(session.ID, new()
{
    Events = [new BetaManagedAgentsUserCustomToolResultEventParams
    {
        CustomToolUseID = call.ID,
        Content = [new BetaManagedAgentsTextBlock { Text = "The outcome of this call is unknown." }],
        IsError = true,
    }],
});
```

This is needed because a call whose result failed to send still appears to be waiting.